# Five wrong assumptions about `GET /v1/sessions`

The endpoint `GET /v1/sessions` lists sessions in Claude Managed Agents (beta) and returns them in pages. Developers used to other APIs often bring these assumptions to it.

**"The list starts with the oldest session."**
It starts with the newest. The `order` parameter sorts by creation time and defaults to `desc`. Send `order=asc` for oldest first.

**"Going backward needs its own request parameter."**
One parameter, `page`, serves both directions. Give it the `next_page` cursor from a response to advance, or the `prev_page` cursor to step back.

**"An empty or failing request marks the end."**
The cursors mark the ends. `next_page` is `null` once no results remain, and `prev_page` is `null` on the first page.

**"A cursor works with whatever sort I choose."**
A cursor is opaque, and it encodes the `order` of the request that produced it. In this sequence the second request returns a 400 error, because leaving out `order` means `desc`:

```
GET /v1/sessions?order=asc&limit=25
GET /v1/sessions?limit=25&page=<next_page from the first response>
```

Repeating `order=asc` on the second request fixes it. To switch direction, start again without a cursor.

**"Every parameter is frozen once paging begins."**
Most are not. The page size, `limit`, may differ from one request to the next, and so may most filters. The exception besides `order` is `created_at`: changing that filter so that the cursor's position falls outside it also returns a 400 error.